# Help desk reply: "The project is right there, so why a 404?"

**Ticket:** Our Python script reads project tags through the Admin API. One project fails with `404`, yet a colleague confirms that it still exists in our Claude Enterprise organization. The call is:

```python
client = anthropic.Anthropic()

project_tags = client.beta.organization.apps.projects.tags.retrieve(
    "claude_proj_01KGp4eZNug9ri4kE35RSppq"
)
```

**Reply:** The shape of the call is correct. Project tags, the labels such as `cost_code` = `CC-4410` that group spend in reports, can't be reached through these beta endpoints on every project, and a `404` doesn't prove that a project is gone.

Four groups of projects are known to produce this error: those protected with trusted devices, deleted ones, those owned by other organizations, and those that claude.ai makes for a feature of its own. Your colleague's check narrows the field.

- **Deleted:** ruled out if the ID in the script identifies the project that your colleague saw.
- **Another organization's:** ruled out on the same condition. The endpoints never let one organization read or set a different organization's tags, so verify this if the ID came from an outside partner's spreadsheet.
- **Protected with trusted devices:** still possible. Ask whether the project has this protection.
- **Created by claude.ai for its own feature:** also still possible.

For a live project in your own organization, the last two are the causes to investigate first. If neither fits, keep in mind that these four groups are only examples, and other projects can return `404` as well.

Privacy settings alone don't explain the failure, since an Admin API key reads and sets tags on private projects too. An empty project wouldn't explain it either: one with no tags returns `tags` as `{}`.